# Flashcards: Anthropic's cost measurements for Claude models

**Card 1.** *Claude Sonnet 5 consumes more tokens per task than Claude Sonnet 4.6 in the SWE-bench Pro coding upgrade measurements. Why is it still cheaper?*
Its per-token price is lower by enough to outweigh the additional tokens.

**Card 2.** *How do Claude Opus 5.5 and Claude Sonnet 5.5 compare at default effort on the 478-problem SWE-bench Pro subset?*
Claude Opus 5.5 at `medium` solved about 5 percentage points more tasks than Claude Sonnet 5.5 at `high`. It cost about twice as much and did slightly more work per task.

**Card 3.** *What is a caching factor, and where do Anthropic's SWE-bench Pro factors come from?*
It is the cost without prompt caching divided by the metered cost. Anthropic re-priced token counts recorded from Claude Opus 5.5 and Claude Sonnet 5.5 runs on 478 problems, charging all input at the input price with output unchanged. In the metered cost, the first request of a task is a cache write.

**Card 4.** *On 10 selected BrowseComp browsing problems, what did the most expensive run cost in each design?*
Claude Fable 5 alone peaked at $84 USD on a run that was also wrong, though it was right in 68 of 70 runs. A Claude Fable 5 orchestrator delegating to one Claude Sonnet 5 worker peaked at $42 USD over 50 runs, with a band of about 20%. All delegated runs were right because the problems were chosen that way.

**Card 5.** *Name two results where Claude Fable 5 alone was cheaper than an orchestrator for equal results.*
On the full, harder BrowseComp set it reached the orchestrator configuration's accuracy for 22% to 30% less. On DeepWideSearch, at `low` effort, it matched an orchestrator with a Claude Sonnet 5 worker for 29% less.